**Is a token just another name for a word? I'd like a fixed characters-per-token ratio for Claude.**

A token is sometimes a word, but not always. Tokens are the smallest individual units of a language model, and one can correspond to a whole word, a subword (a piece of a word), a character, or, in the case of Unicode, even a byte. No single ratio covers Claude, because the number of characters per token depends on both the model and the language of the text. A figure that works for English on one Claude model may be off for another model or language. For exact numbers, run token counting with the model you intend to use.